Ines authenticates her TypeScript agent through an `apiKeyHelper` in her user `settings.json`. She plans to resume sessions from a Redis-backed store and wonders whether she must copy that file somewhere by hand, since resumed runs use a different config directory.

On a current TypeScript Claude Agent SDK she does not. When a `SessionStore` (the adapter that mirrors transcripts to external storage) returns a transcript, the SDK runs the subprocess in a temporary config directory and seeds it from the real one. TypeScript brings over three things: credentials, `.claude.json`, and the user `settings.json`, with a few keys stripped. Auth set up in settings, `apiKeyHelper` included, therefore keeps working on a resume from the store. The version matters: before Agent SDK v0.3.222, the TypeScript SDK copied just credentials and `.claude.json`. Ines should confirm she is on v0.3.222 or later. The Python SDK does not copy the user `settings.json`.